**The token exchange fails for lack of a secret**

Noor's event-registration connector gets users through the consent screen, then stalls. Her token endpoint rejects Claude's request because no client secret came with it, and she can't find one to issue.

Her authorization server identifies Claude through a Client ID Metadata Document (CIMD), in which Claude's `client_id` is an HTTPS URL serving its registration details. When Claude uses CIMD with `token_endpoint_auth_method: "none"`, it authenticates as a public client, one that presents no secret. The token endpoint must therefore accept requests protected only by PKCE (RFC 7636), without a client secret. Noor needs to relax that check to match the `"none"` value her metadata advertises in `token_endpoint_auth_methods_supported`.

There is another path. If the authorization server metadata lists `private_key_jwt`, Claude can present a second, confidential metadata document instead.